Subscribers to a beekeeping newsletter received an issue that ended at "check the hive for". The drafting tool had joined up the text pieces streamed by its agent and mailed the result.

Those pieces are `event_delta` events, a beta preview feature of Claude Managed Agents. Under load, the server might shed them: the client keeps a contiguous prefix of the text and receives no more deltas for that event. The buffered `agent.message`, emitted after the model request completes, still holds everything. An accumulated preview must never serve as final output. With the Python SDK:

```python
with client.beta.sessions.events.stream(
    session.id, event_deltas=["agent.message"]
) as stream:
    for event in stream:
        match event.type:
            case "event_delta":
                print(event.delta.content.text, end="")  # display only
            case "agent.message":
                final_text = "".join(
                    block.text for block in event.content if block.type == "text"
                )
            case "session.status_idle":
                break
```

The tool should mail `final_text`.